After a reorganization, a Slack Org Admin at a publishing group on Enterprise Grid takes Claude out of every workspace at the organization level and closes the ticket, noting that everything related to Claude is gone.

The note overstates what happened. Removing an org-wide installation of the Claude app for Claude Tag doesn't delete data on its own. This holds whether the installation is removed from the whole grid or from just one of its workspaces. The Claude data is held on Anthropic's side, and deleting it takes a step in Claude: an Owner of the Claude organization disconnects the Grid in the organization's Claude Tag settings. The Org Admin should reopen the ticket and ask an Owner to do that.